**I joined terminal and Claude Desktop telemetry on `user.id` and nothing matches. Same user, same Claude apps gateway. Why?**

The attribute means different things on each side. Terminal Claude Code sessions signed in through the gateway stamp the identity provider's `sub` claim, the user's subject, under `user.id`. On Claude Desktop and Cowork exports, `user.id` is an anonymous identifier instead.

Desktop and Cowork put the subject in `enduser.sub`. Match that attribute against the terminal's `user.id`, and one query covers a user's terminal, Desktop, and Cowork usage together. Getting `enduser.sub` requires Claude Code v2.1.274 or later on the gateway server.